**Q: personal key vs service account key vs workspace key in the Claude Console. Quick rundown?**

The first two were added on August 27, 2026. Each is tied to an account and carries that account's permissions.

- **Personal key:** acts as you, and stops working when you leave the organization.
- **Service account key:** acts as a service account, and stops working when that service account is archived.
- **Workspace API key:** remained supported as a legacy option.

When choosing between the two newer types, consider which event should end access: a person leaving the organization, or a service account being archived.